**Lab exercise: correct a mistyped invitation with the Claude Admin API**

*Scenario.* An administrator of a Claude Console organization invited a new developer but misspelled the email address. The task is to locate the faulty invite, delete it and send a correct one, using the Python SDK.

*Before starting.* Export an access token with the `org:admin` scope as `ANTHROPIC_AUTH_TOKEN` and unset `ANTHROPIC_API_KEY`. Sending an invite is a sensitive action, and by default a Claude Console organization takes only that kind of token for it. Administrators of a Claude Enterprise organization should not follow this lab; the User management samples cover their case.

*Part 1: find it.*

```python
import anthropic

client = anthropic.Anthropic()
for invite in client.organization.invites.list(limit=10):
    print(f"{invite.id}: {invite.email} ({invite.status})")
```

*Part 2: delete it by ID.*

```python
deleted_invite = client.organization.invites.delete("invite_015gWxHNr6h6TdRPZTmuCGnn")
print(deleted_invite.id)
```

*Part 3: invite the right address.*

```python
invite = client.organization.invites.create(email="user@example.com", role="developer")
print(invite.status, invite.expires_at)
```

*Check your understanding.*

1. Does Part 1 print only the invites that are still waiting for a reply? It does not. The list holds pending, accepted and expired invites, so read `status` before choosing one to delete.
2. The organization has sent 25 invites. How many lines does Part 1 print? It keeps going past the first ten, because the loop fetches additional pages automatically and `limit=10` is merely the page size.
3. Which fields does Part 3 give you to record? The new invite includes `id`, `email`, `status` and `expires_at`.